It is the eighteenth of the month, and Henrik, a media buyer for a hotel chain, cannot tell whether his summer campaigns will overshoot their allowance or leave money unspent. He has three questions: where spending stands now, where it will end up, and how much to spend each remaining day.

Those three figures are what `budget-pacing`, part of the Whatagraph Marketing plugin for Claude, reports. It compares spend to date against plan. It projects spend at month-end or at flight-end, meaning the close of a campaign's run. It also gives the daily spend needed to land on budget, which is the number Henrik can act on. The pacing view works across clients, channels and campaigns, and the listing notes that it works with monthly budgets.